`event.delta.thinking` holds the reasoning text of a `thinking_delta` in a Claude API stream read with the Anthropic Python SDK. On Claude Opus 5.6 it has content only when the request opts in with `"display": "summarized"`:

```python
with client.messages.stream(
    model="claude-opus-5-6",
    max_tokens=64000,
    thinking={"type": "adaptive", "display": "summarized"},
    messages=[{"role": "user", "content": "Plan a database migration"}]
) as stream:
    for event in stream:
        if event.type == "content_block_delta":
            if event.delta.type == "thinking_delta":
                print(event.delta.thinking, end="", flush=True)
```

Timing differs by model: Claude Opus 5.6 and Claude Sonnet 5.6 send the summary only after the thinking block it describes has finished.